When every user of an MCP server sees exactly the same tool list, prompt list or resource template list, a shared gateway or caching proxy can keep one copy and hand it to anyone. A list that varies per user does not qualify, because the response must hold nothing user-specific. The 2026-07-28 Model Context Protocol specification lets a server grant this permission to clients, gateways and proxies by setting the `cacheScope` field to `"public"`.